**Checking web access on a Pro, Max, or Ultra plan**

An independent biotech consultant, Sofia, asks Claude to look up entries in a public scientific database. It worked last month, but now Claude says it can't reach the site. She has an Ultra plan.

When Claude Science (beta) can't reach a website or database on a Pro, Max, or Ultra plan, Sofia has three things to check in **Settings > Capabilities**:

- **Use the internet while making files** is on. Some accounts call it **Allow network egress**.
- **Allow plugin-listed web requests** is on.
- No new plugin site is waiting for her to allow it. If she sees a notice about new resources, she allows the new sites.

After that she asks again. If Claude still can't reach the site, she waits a few minutes and starts a new chat.